**Is `thinking_binding` a safe flag to flip on right away for our Messages-format gateway?**

Only after one check. On a self-hosted Claude Managed Agents server whose gateway uses the `anthropic-messages` format, setting `inference.thinking_binding` to `true` keeps a model's earlier thinking. It depends on the gateway forwarding both the whole `anthropic-beta` header and the `thinking.block_binding` request field. If the gateway doesn't forward them, turns can fail.

So work in this order:

1. Confirm that the gateway forwards `anthropic-beta` and `thinking.block_binding`.
2. Add the setting to the server's settings file, and restart your servers.

```yaml
inference:
  thinking_binding: true
```

The line sits directly under `inference`, next to your existing `provider`, `gateway`, and `credentials` settings.